When a clinician hedges a finding with "cannot exclude", "borderline", "possible" or a bare "?", the finding is coded `possible`. When the note negates it, through wording like "no evidence of", "denies" or "afebrile", the code is `absent`. Without such cues, the default `present` stands. These three values make up the `presence` axis in the assertion scheme of clinical-note-extract, the note-extraction skill in the healthcare plugin of Anthropic's anthropics/healthcare repository on GitHub.